# Exercises with solutions: Claude API tool use

**Exercise 1.** A news-digest service enables `web_search` and no other tool. A teammate begins writing code that wraps search output in a `tool_result` block, the block that returns a tool's output to Claude. Is that code needed?

*Solution.* No. `web_search` is server-executed, along with `web_fetch`, `code_execution` and `tool_search`. Anthropic runs the code for these four, the developer enables the tool in the request, and the application never constructs a `tool_result` for them.

**Exercise 2.** In that same service, when does the search run relative to the response, and is there an exception?

*Solution.* The turn calls only server tools, so the server-side loop performs the search and passes the output to the model before the response arrives. The exception is a loop that stops before it completes, most often because it pauses, which the response signals with `stop_reason: "pause_turn"`.

**Exercise 3.** A developer who has built typed service interfaces for years asks what carries over to Claude tools and what is new.

*Solution.* The method carries over: define the schema, handle the callback, return a result. The new part is the caller, a language model that chooses which function to call based on the conversation.

**Exercise 4.** A user-defined tool named `render_video` is slow. What option does the Claude API offer besides waiting for it to finish?

*Solution.* Async tools, which are optional and intended for slow user-defined tools. The application answers the call with a `tool_result` block while the render is still running and sends the output later. The standard client loop, which runs the tools and continues while `stop_reason == "tool_use"`, has to be changed if the application uses them.